**Proving a tunnel's domain and certificate**

The one test that proves the domain and the certificate of a Claude Enterprise MCP tunnel are correct is a tool call that travels through it. A member of the organization connects to the tunneled server's connector in claude.ai and has Claude use one of its tools. Checking the tunnel client's log beforehand answers a narrower question, namely whether the connect token was accepted. That narrower result is what the `relay authenticated` line in the `tunnel-client` log reports.